**Stopping and clearing feedback bundles in Claude Desktop on 3P**

Feedback reports that users save on Code sessions, a feature of Claude Desktop 20.3155.0 or later, remain in `~/.claude/feedback-bundles/` after Claude Desktop on third-party (3P) is reset. Claude Code's own cleanup may remove the older ones; anything else stays until you delete it separately. An administrator who wants to turn these reports off sets `disableNonessentialTelemetry` to `true`.